**I run design operations for a large company, and off-brand decks are a constant headache. What does Gamma offer for keeping everyone's output consistent?**

Gamma, the AI content creation platform available on the Claude Marketplace, has three features aimed at this: brand kits, workspace templates and smart layouts. Its marketplace listing groups them under the heading of staying on brand at scale and says they keep every deck and doc consistent across an entire organization. The claim covers documents as well as presentations, and it applies to the whole organization, beyond a single team or author. That consistency is the listing's stated result of using the three features.